JSON shaped like a Rust type, already deserialized into that type, is what structured outputs deliver in the beta Anthropic Rust SDK. A project gets there in two moves. It turns on a Cargo feature named `schemars`, for example by running `cargo add anthropic schemars serde --features anthropic/schemars,serde/derive`. It then sends the Claude API request through `parse()`, naming the target type, such as an `Order` struct for a request built with `Model::ClaudeOpus5_6`:

```rust
let reply = client.messages().parse::<Order>(params).await?;
```